**Proxy settings: location, notation, and reach**

Proxy settings in a Claude Enterprise MCP tunnel apply to every route at once. They live under `gateway.config` in chart values, or in `config/mcp-proxy.yaml` on Docker Compose. A dot in a setting's name stands for a nested key, so `upstream.tls.include_system_cas` becomes:

```yaml
upstream:
  tls:
    include_system_cas: true
```

Reuse an `upstream` key that is already present. Whatever you change for a new server, keep the values that your other servers need.